**Troubleshooting: 400 errors when continuing a mixed Claude `tool_use` response**

A mixed response from the Claude Messages API holds at least one client tool call, which your code runs, alongside a server tool call that the API hasn't run yet. Mistakes in the follow-up request produce a 400 `invalid_request_error`. The wording below is for web search, and other server tools put different names in the messages.

| Error text includes | What went wrong |
| --- | --- |
| ``but no `web_search` tool was provided`` | The waiting server tool was removed from `tools`. |
| `` `tool_use` ids were found without `tool_result` blocks immediately after `` | A `tool_result` block is missing, or other content precedes the results. |
| ``was found without a corresponding `web_search_tool_result` block`` | Text or other content follows the results. |
| `only tool_result blocks are allowed` | Content follows the results while programmatic tool calling is in use. |

For the first error, restore the original `tools` array. For the second, confirm that every client `tool_use` block has its own `tool_result` and that nothing sits ahead of them in the user message.

The last two share a cause. Anything placed after the `tool_result` blocks closes Claude's turn, yet the server tool has not delivered its result. Strip the message down to `tool_result` blocks alone. The API can then attach your results to the open turn, run the deferred tool and continue. If Claude called that tool directly, its result block is the first item in the next response's `content`.

When the removed text was something Claude needs to see, hold it until a response ends with neither `tool_use` nor `pause_turn`. At that point, add it to the same `messages` list as a new user message.